Neither a confident-looking ranking nor an approaching review deadline counts as a reason to skip testing how a weighted comparison of options responds to different criterion weights. That test, the sensitivity analysis, is mandatory for each trade study Claude prepares under the trade-study-report skill. The skill ships in Claude for Manufacturing, a plugin kept in the anthropics/claude-plugins-official repository on GitHub, and it allows no exception to the requirement.